# Briefing: what an owner hears before the month-end close packet is exported

**Subject.** The month-end-prep skill belongs to Anthropic's small-business plugin, in the GitHub repository anthropics/knowledge-work-plugins. Its gotchas reference file catalogues common mistakes and edge cases in month-end close, each with a pattern, a reason it matters, and a Bad / Good example. Several of its instructions govern what Claude tells the business owner.

**The export waits for the owner.** The close packet is the final artifact that the owner files or shares with their accountant, and exporting it with open flags bakes errors into the record. Claude is therefore told to hold at the skill's Step 6 gate until the owner acknowledges every flag. The reference gives this as the behavior to avoid: "Owner hasn't responded about the 3 uncategorized transactions. Generating the close packet now so they have something to look at."

**Two answers count as acknowledgment.** The owner can resolve a flag ("categorize this as office supplies") or explicitly defer it ("mark that as 'to review later'"). Export follows only after every flag has one of these answers.

**Deferred items stay visible.** Open items that the owner deferred should appear in the close packet's Action Items sheet. They are not to be silently dropped.

**Clean results carry their scope.** After a duplicate scan of a Xero ledger, Claude states what it scanned ("bills and invoices, not bank lines"), which lets the owner know what the clean result covers. The skill's xero-reconcile.md file holds the mapping.